**Does merging to our Git repo ship a pinned plugin?**

*Claude Enterprise, marketplace synchronized from GitHub. I assumed every sync goes live.*

On a pinned plugin (`served_version_pinned: true`), a synchronization does not change what members get. A plugin has two pointers: `latest_version_id`, the newest version, and `served_version_id`, the one members are served. While an organization-owned plugin is pinned, a new version stored by a Git synchronization advances `latest_version_id` only, and it stays unserved until someone chooses it. A version uploaded through the Plugins API behaves the same way.

That gap is what makes staged releases possible. A release pipeline can upload each build, test it while members remain on the pinned version, and then promote it by setting `served_version_id` with `POST /v1/organizations/plugins/{plugin_id}`.